Three details describe a bundled script to Claude in an Agent Skill: what it is for, how to invoke it, and what it outputs. For `analyze_form.py`, the purpose fits on one line, "Extract all form fields from PDF", and the invocation is written out in full:

```bash
python scripts/analyze_form.py input.pdf > fields.json
```

A JSON sample such as `{"field_name": {"type": "text", "x": 100, "y": 200}}` shows the shape of the result. Name and purpose, command, and output format together make a good pattern for documenting a utility script.